**Doesn't `claude plugin validate` go out and check everything my Claude Code marketplace points to?**

No. `claude plugin validate` reads only the files inside the marketplace directory, which is the directory that contains `.claude-plugin/marketplace.json`. A plugin that lives in a separate GitHub repository is outside that directory, so validation doesn't look at it.

This means a Claude Code plugin marketplace can pass validation and still fail at two later points: when you add the marketplace, and when you install a plugin from it. A reserved official name is refused at the add step, for example, and a mistyped `repo` in a `github` source shows up at install. Add the marketplace and install its plugins on your own machine before sharing it.